Keeping tactical work in line with high-level strategy is a job Claude can support by managing portfolios, initiatives, objectives and key results in a team's Craft.io account. Craft.io is a product management platform that connects to Claude, and its Claude marketplace listing files this alignment work under the capability called "Strategy."